# Pairing Session: Planning an Order-Lookup Agent on the Claude API

Two engineers, Mara and Dev, talked through an agent that calls a `lookup_order` tool with thinking turned on.

**Dev:** I want the lookup on every order question, so I'll set `tool_choice` to `any`.

**Mara:** Which thinking type does the service use?

**Dev:** Extended thinking, for now.

**Mara:** That type is deprecated, and it answers `any` or `tool` with a 400 error. The values `auto` and `none` are the ones that work with both extended and adaptive thinking.

**Dev:** How do I get the call without forcing it?

**Mara:** Pick `auto` and state in the prompt when `lookup_order` should be called. That lets Claude think before the call. If your real worry is malformed data, strict tool use or structured outputs guarantees the shape of the input or the answer.

**Dev:** The chat window should show a line like "Checking your order" when Claude writes one. I'll read the `text` blocks.

**Mara:** That covers only one case. A remark ahead of a call is a `text` block, but some models send it as a progress update in a `thinking` block.

**Dev:** After I display it, can I rebuild the assistant message from just the `tool_use` block?

**Mara:** No. Return the message whole with the tool result, keeping each `thinking` and `redacted_thinking` block where it was. Claude is carrying on with the same response, and the reasoning that produced the call has to be there.

**Dev:** So the display code reads from the message and never modifies it.

**Mara:** Right. You could also use the tool runner, which sends the blocks back for you.